**We run Claude Models on Google Cloud (Anthropic managed). How do I reach the EFS application, and will I get an email with the result?**

Start in the Claude Console, because on this platform and on Claude Platform on AWS it's the only way to sign in to the Verification Portal. To apply for Enterprise Frontier Safeguards (EFS, in beta):

1. On the Console's [Grants or Programs](https://platform.claude.com/settings/grants) page, click **Open Verification Portal**.
2. Sign in and click **Apply** on the **Enterprise Frontier Safeguards** card.
3. Click **Start application** and follow the prompts.

Anthropic does email the decision, but on these two platforms the message might not reach you. Check the portal as well.